**The Claude Sonnet 5.6 migration checklist: first and last steps**

The migration checklist for Claude Sonnet 5.6 covers Messages API code and varies with the model you are leaving, but its opening and closing steps never change. It opens with updating the model ID to `claude-sonnet-5-6` and confirming that your platform, deployment, region, SDK, and any gateway support that model. It closes with testing in a development environment, which comes before you switch production traffic.